A pull request that a person approves is the end point of one fix workflow that Anthropic teaches for security findings. Along the way, attendees get a failing test and a drafted patch, and a separate agent reviews that patch. Anthropic names the exercise "Fix with proof" and runs it within the virtual workshop "Claude for Security Leaders, Level 2."